The burst-of-changes rule for Security posture, which detects one person making many attestation changes quickly, separates what it counts from when it alerts. Counting uses `created_at` and spans every Compliance API Activity Feed activity stored in your security information and event management (SIEM) system, so the result reflects the person's pace and not your ingestion's. Alerting is limited to groups that contain an activity stored since the rule's last run. A late activity therefore joins a burst whose other activities were stored earlier.